Diego added a button to his chat interface that sends `/context` as a prompt through the TypeScript Agent SDK. He then wrote a handler for system messages with `subtype: "local_command_output"`, because the name looked right. The handler has never fired, and his side panel stays blank.

The type behind that subtype, `SDKLocalCommandOutputMessage`, is defined with `type: "system"` and a `content` string, but Claude Code doesn't emit it. When you send a command such as `/context` or `/usage` as a prompt, its output arrives as an `SDKAssistantMessage`. Diego should remove the `local_command_output` branch and fill the panel from the `SDKAssistantMessage` that the session returns. Printing the whole stream shows him where the output lands:

```typescript
import { query } from "@anthropic-ai/claude-agent-sdk";

for await (const message of query({ prompt: "/context" })) {
  console.log(message);
}
```